The changelog and the version records of Anthropic's Ruby SDK are produced by an automated process. `CHANGELOG.md` and the `README.md` version block are on the list, and so are `.release-please-manifest.json`, `lib/anthropic/version.rb` and the entry for the `anthropic` gem itself inside `Gemfile.lock`. The CLAUDE.md file of anthropics/anthropic-sdk-ruby attributes all five to release automation.